**Four techniques for writing prompts to Claude**

Someone working on the wording of prompts for the Claude API can study four techniques on Claude Academy. The first is clarity and directness, the second is specificity, the third is structuring a prompt with XML tags, and the fourth is supplying examples. They are taught in that order, right after the lessons on prompt evaluation, in the "Prompt engineering techniques" module of "Building with the Claude API."